After his manufacturing company absorbed a smaller competitor, finance manager Kwame inherited a spreadsheet of salaries and pay ranges that nobody had reviewed. He wants to see who sits unusually high or low and how the figures compare with what other employers pay.

The `/comp-analysis` skill in Anthropic's HR plugin, published in the anthropics/knowledge-work-plugins repository, covers this under its option for uploading comp data. Kwame can upload a CSV or paste his comp bands, the pay ranges with a minimum, midpoint and maximum. The skill then has Claude do three things: analyze placement, identify outliers and compare the data to the market. The first two address his question about unusual salaries inside the merged company, and the third addresses his question about outside pay.